`requiredMinimumVersion` is a key in a computer's managed settings that limits the use of old Claude Code versions. It matters because a version that predates the organization sign-in ignores the Enterprise Admin Console settings, and it ignores `enforceAnthropicSignIn` too. There is one exception to observe: on a computer that also runs Claude Desktop on your provider, don't set `requiredMinimumVersion`.